**I've been handed the managed settings for Claude Code and told to "push our plugins to everyone." Which settings does that mean?**

Two keys and one option. In managed settings, you register the company's plugin marketplace and turn its plugins on for everyone using `extraKnownMarketplaces` and `enabledPlugins`. You also set `autoUpdate` there: putting `"autoUpdate": true` on the marketplace's `extraKnownMarketplaces` entry enables background auto-update, Claude Code's unattended refresh of marketplaces and plugins, for everyone who receives those settings. That is the administrator's share of a company-wide rollout. The marketplace owner still maintains the catalog repository, and each person still needs read access to a private git repository with credentials stored on their machine.